**My cleanup logic looks for `deleted_at` on everything. It works for chats, but it never fires for remote sessions. Bug on my side?**

Your logic assumes one deletion signal, and the Compliance API uses two. When a user deletes a chat in claude.ai, the chat keeps its place in the list and `deleted_at` is populated, although the content can no longer be retrieved. Remote sessions, meaning sessions that run in the cloud, leave no such entry. After deletion, a remote session drops out of the listing completely, and requesting it from the messages endpoint returns 404. Keep the `deleted_at` check for chats, and write a separate branch for remote sessions that expects a missing list entry and a 404.